**Q: Our firm uses MoneyGuide. Which planning numbers end up in the review prep that Claude builds?**

The `/pre-meeting` skill in Anthropic's Claude for Financial Advisors plugin pulls net worth from the planning platform (MoneyGuide is its example), broken into total, assets and liabilities. It also pulls the plan's last-updated date, which tells you when the plan was last updated but says nothing about what changed in it. Two further items are conditional. Probability of success is pulled only when the household has a plan, and the same holds for goals, each of which comes with its name, initial expense and start year.